Two product lines at a fitness-coaching company are being merged. The workout planner's AWS account calls Claude on Amazon Bedrock and was linked to one Anthropic organization. The nutrition app's gyms already have user profiles, the records that tie each request to an end customer, in a different organization on the Claude API. The developer's plan was to detach the AWS account and attach it again to the nutrition app's organization over a weekend.

That plan has no self-service path. You can't unlink an account or project yourself, and the Verification Portal refuses an account that's already linked to another organization. Moving a linked AWS account or Google Cloud project from one organization to another goes through your Anthropic account team, so the developer should contact them. Until the move happens, the account shouldn't send IDs of profiles from the organization it isn't linked to.